Importing claude.ai history from a file into Claude Desktop on third-party (3P) starts with getting that file from claude.ai itself. The user opens **Settings > Privacy** on claude.ai, goes to **Export data**, and clicks **Export**. A Team or Enterprise member who finds no such page should ask a workspace owner to enable member data export, the setting that lets members download their own history. Owners in a HIPAA-ready organization can't enable it, while personal claude.ai accounts can always export.